**Turning raw logs into code changes**

A batch of CloudWatch logs has to be reduced to distinct problems before anything gets repaired. In the automated debugging workflow from the Claude with Amazon Bedrock course, Claude does that reduction: it reads the logs, drops the duplicate entries and picks out each unique error. It then tries to resolve every one by editing the relevant code. The first activity is called error processing, and the second is called fix implementation.